Expecting to show that the company owns its AWS account, an administrator at a genealogy research service has begun collecting billing screenshots. The service wants to offer customer-controlled storage to the archives that use its Claude features through Amazon Bedrock.

The proof that an Enterprise Frontier Safeguards (EFS) platform application relies on comes from AWS. Outbound identity federation lets AWS confirm to Anthropic that the account belongs to the applicant. The administrator turns it on with one command:

```bash
aws iam enable-outbound-web-identity-federation
```

This step comes first, and the application for `anthropic-efs-platform` is started afterward. The applicant also needs an AWS role whose permissions include two actions, `sts:GetWebIdentityToken` and `sts:TagGetWebIdentityToken`, so the role's policy is worth checking for both before the work begins.